Poe is Quora's AI platform, and Anthropic's May 7, 2025 web search announcement said Quora was bringing web search to it. Spencer Chan, Head of Poe Product at Quora, called Anthropic's web search tool "a welcome addition to the Poe platform." He said: "It is cost effective and delivers search results with impressive speed, which will benefit people who need access to real-time information while using Claude models on Poe."